A small publishing team runs a Model Context Protocol (MCP) server that drafts book blurbs. The developer wants to pick the model herself, tune its parameters and stream the text as it is generated, but today the server hands each request to the user's client and takes what comes back.

That hand-off is MCP Sampling, in which a server requests LLM completions from the client through `sampling/createMessage`. SEP-2577, a Final MCP proposal created on 2026-04-14, deprecated Sampling and named the alternative: servers that need LLM capabilities can integrate directly with LLM provider APIs. Doing so gives the server full control over model selection, parameters and streaming.

She can replace the `sampling/createMessage` request with a call from her server to the provider she chooses. The existing path remains functional during the deprecation period, so she can switch without downtime pressure.